Owen runs infrastructure for a small company and has been asked to make a bug-fixing service reachable from the internet so that error alerts can arrive. He needs to know how much of the server to open up.

The service is the Sentry autofix quickstart for Claude Managed Agents, and its README gives two pieces of advice for the time before deployment. First, expose only `/webhooks/sentry` through the tunnel or proxy. Second, keep the `HOST` setting on `127.0.0.1` unless auth has been placed in front of the other routes.

The reason is the server's `GET /` route, which lists the fixes the process has started along with the agent's summary of each, and has no auth. Owen therefore configures his proxy to forward the one webhook path and leaves the server bound to loopback, which is its default.